**`RawMessageStreamEvent`: the path down to generated text**

`RawMessageStreamEvent` is the chunk type of a Claude message stream in the Anthropic Java SDK, and generated text sits three accessor hops below it. First, `event.contentBlockDelta()` leads to the content block delta event. Second, `deltaEvent.delta().text()` leads from there to the text delta. Third, `textDelta.text()` yields the text to print. In a synchronous pipeline over a `StreamResponse<RawMessageStreamEvent>`, the first two hops become `flatMap` steps:

```java
streamResponse.stream()
    .flatMap(event -> event.contentBlockDelta().stream())
    .flatMap(deltaEvent -> deltaEvent.delta().text().stream())
    .forEach(textDelta -> IO.print(textDelta.text()));
```